**Q: Two annoyances since we moved Claude Code to Vertex: `/logout` is gone, and we're hitting rate limits. Should I be asking Anthropic about these?**

Both come down to Google Cloud. The missing command is expected: when Claude Code runs through Google Cloud's Agent Platform (formerly Vertex AI), `/logout` is unavailable because your Google Cloud credentials handle authentication. If what you want is to switch credentials, project, or region, run `/setup-vertex` after signing in to reopen the login wizard. For higher rate limits on Agent Platform, the team to contact is Google Cloud support.